A hobbyist's weather-station hub accepts Claude account logins, and the only helper available is a general cryptography library. It can check a signature when handed a key, but it won't choose the key.

Manual verification fits this case in Sign in with Claude, a Beta Service that can change during the beta. The ID token's header supplies two values: `alg` names the signing algorithm and `kid` names the signing key.

1. Fetch the keys from the `jwks_uri` listed in the discovery document.
2. Check that `alg` is the **ID token signing algorithm** on the app's **Settings** tab in the Claude Console (accept ES256 and RS256 during a switch).
3. Select the key whose `kid` and `alg` both match the header.
4. Verify the signature with that key, using the cryptography library.

If no key matches, fetch again, and reject the token if there is still none.